Success and failure look alike at the HTTP level when the Claude API is asked to summarize a conversation: either way the status is 200. A finished summary arrives as a lone signed `compaction` block with `stop_reason: "compaction"`. When nothing could be written, `content` is empty and `stop_reason` holds whatever ended the summarization call, `max_tokens` being one example. These are the two response forms of on-demand compaction, in beta as `compact-2026-09-04`.